# Projects and user profiles in Enterprise Frontier Safeguards on Amazon Bedrock

Enterprise Frontier Safeguards (EFS) keeps retained prompts and responses in storage that the customer controls. When a platform offers it to end customers through Amazon Bedrock, two objects represent each customer. A Bedrock project isolates the customer within the platform's AWS account, and a user profile identifies the customer to Anthropic.

The link between the two is fixed: a linked project cannot be reassigned to another profile. Replacing a profile therefore means onboarding again with both a new profile and a new project. The profile shouldn't change at all, and a platform that must change it may do so no more than once in any 30-day period.

Business arrangements shape the profile. An end customer keeping a profile it already has gets that profile marked as eligible, with no new one created. One that purchases API access from the platform has access type `passthrough`. One that serves Claude onward to its own customers needs two profiles, as only internal use receives EFS.

Both identifiers travel with each EFS request, in positions that depend on the API. Messages reads the project from the `anthropic-workspace-id` header, and `InvokeModel` reads it from the `X-Amzn-Bedrock-ProjectIdentifier` header; both take `user_profile_id` in the body. `Converse` expects `projectIdentifier` in the body and `user_profile_id` inside `additionalModelRequestFields`. Streaming versions follow the same placement, and AWS SDKs take the project as `projectIdentifier`.

Access then needs upkeep. The platform monitors each customer's approval status and uses the newest eligibility list, Anthropic's list of eligible customers, when onboarding new ones. It also restores an unavailable storage key or bucket within 24 hours, after which the customers relying on it can lose access to the models that EFS covers.